**Turning off the approval check for a GitHub organization**

To stop Claude's approval check across a GitHub organization, someone with an Owner role or the Claude Ship Admin permission works from claude.ai/admin-settings/claude-ship, the page at **Organization settings > Claude Ship**. They find the organization's row, click **Edit**, and switch off **Claude Approvals**. The same route works for an individual repository, on the condition that its **Edit** dialog shows the **Claude Approvals** option.